**Output shape prompting on the Claude API**

Specifying the output shape means telling Claude in the prompt precisely what a complete answer looks like, ideally with an example. It shortens the visible response while `max_tokens`, the hard ceiling on generated tokens, stays generous. For an auto-insurance claim decision, the prompt gives a one-line template and then a filled-in sample line:

```
Respond with exactly one line and nothing else:
DECISION: <APPROVE|DENY|SUPERVISOR|FRAUD> | AMOUNT: $<n> | REASON: <≤20 words>
Example — DECISION: APPROVE | AMOUNT: $3700 | REASON: covered collision, clean history, within authority.
```